Semgrep's AI features are built on a variety of prompt chains and evaluation loops, according to Anthropic's case study of the cybersecurity company. These chains and loops reference two kinds of input. The first is project-specific information: dependencies, prior fixes and dataflow traces. The second is input from Semgrep's own non-AI analyses. Semgrep compares how different models perform on these prompt chains through an evaluation process.